**Troubleshooting: claude.ai connectors missing or rejected in Claude Code**

Connectors are MCP (Model Context Protocol) servers added in claude.ai, and Claude Code lists them under `/mcp`. Three different problems can keep one from working.

**A connector you added isn't listed.** Claude Code fetches connectors only when a claude.ai subscription login is the active authentication method. An earlier `/login` doesn't help if any of these applies:

- `ANTHROPIC_API_KEY`, `ANTHROPIC_AUTH_TOKEN`, or `apiKeyHelper` is active.
- A third-party provider is active, such as Amazon Bedrock or Google Cloud's Agent Platform.
- The credential comes from `ANTHROPIC_PROFILE`, the federation variables, or an active Anthropic profile.
- `CLAUDE_CODE_OAUTH_TOKEN` contains a token produced by `claude setup-token`.

Run `/status` to see which method is in use. Depending on the answer, unset the environment variable, remove the `apiKeyHelper` setting, or switch off the profile. Then run `/login` and select your claude.ai account.

**The list didn't load at session start.** A temporary network problem can interrupt the fetch. Claude Code tries again in the background, up to three times, and the connectors show up as soon as one attempt succeeds. If they remain absent, restart Claude Code, which fetches the list again.

**The connector shows `session token rejected`.** The detail view may instead read `claude.ai rejected the session token`. The rejected credential is the token from your Claude Code login, not the connector's own authorization in claude.ai, so authorizing the connector again leaves the state unchanged. Clear it in this order:

1. Run `/login` to sign in again.
2. Reconnect the connector from `/mcp`.